**We never bothered with request signing. Our Bedrock integration authenticates with an Amazon Bedrock API key. Can that same key talk to Claude Platform on AWS?**

You'll need a different key. Claude Platform on AWS, the Anthropic-operated offering you reach through your AWS account, supports API key authentication, but with its own Claude Platform on AWS API key. Getting a new one is part of the migration, whether your Amazon Bedrock API key was serving a `bedrock-mantle` integration (the Messages API on Bedrock) or a `bedrock-runtime` integration (InvokeModel and Converse).

Having the key isn't the whole job. You also need the IAM permissions to use it, so put two items on the migration checklist: create the new key, and grant the IAM access that goes with it.